**Does `/commercial-legal:review` send DPAs and SLAs to their own separate review skills?**

No. In this skill from the Commercial Counsel plugin (Anthropic's claude-for-legal repository), both are handled as notes for a section of another review skill. A title containing Data Processing Addendum, DPA or Data Processing Agreement is noted for the data protection section of vendor-agreement-review, and that holds whether the document is an exhibit or standalone. A title containing Service Level Agreement or SLA is noted for the SLA section of saas-msa-review, the skill for SaaS subscriptions. The routing table lists the SLA case for an exhibit, whereas the DPA row covers both forms.